**Can I have Claude Code work on two things at once in the desktop app, or is it one conversation at a time?**

Several at once is fine. In the Code tab of Claude Desktop, every conversation is called a session, and each session keeps a chat history of its own. The sidebar lists your sessions and lets you run a number of them in parallel, so a bug fix can proceed in one while a refactor proceeds in another.

Sessions also aren't tied to the computer in front of you. A session can run on your own machine, in the cloud, or over SSH.